`claude plugin validate` is a Claude Code shell command that takes a plugin's directory as its argument. It catches JSON syntax problems in the plugin's hooks file, `hooks/hooks.json`, so plugin authors can run it before they publish:

```shell
claude plugin validate <plugin-directory>
```

Invalid JSON is one of the problems that make hooks fail to load with errors such as `Couldn't load hooks from <path>`.